**Troubleshooting: browser tasks in the Claude Code VS Code extension**

These entries cover questions about letting Claude use Chrome from the Claude Code VS Code extension. Everything shown is typed in the prompt box at the bottom of the chat panel.

*I typed `/chrome` and expected Claude to test my app.* The `/chrome` command is for checking or managing the connection to Chrome. To give Claude browser work, type `@browser` followed by the task.

*I want to check the connection to Chrome.* Type `/chrome`. The Claude in Chrome prerequisites should also be checked before you send an `@browser` task.

*I copied an example prompt and it points at the wrong address.* The following prompt has Claude check a local dev server for console errors:

```text
@browser go to localhost:3000 and check the console for errors
```

The address `localhost:3000` is a stand-in. Replace it with the address where your own app runs.

*New tabs appeared in Chrome during the task.* This is expected. Claude opens new tabs when it carries out browser tasks.

*Claude reached a page that requires signing in.* Browser tasks share your browser's login state. If you are already signed into a site in your browser, Claude can access that site during an `@browser` task, and this holds for any site where you are signed in.